A connection to api.pagespool.com comes with one of the Claude marketplace plugins through a component called Pagespool for CairoSVG. That component is packaged alongside a second one, certificate-maker. Together the two make up what is included in Certificate Maker, the plugin that produces one printable certificate per person from a list of names.